**Knowing when to leave the resume loop**

A loop that continues a long Claude response across requests should exit as soon as a response offers no `available` resumption token. The check has to tolerate a missing field, because a response ending at `end_turn` or `tool_use` omits `resumption` entirely. In the Resumable Messages beta on the Claude API, the object to inspect is `stop_details`. This Python SDK check, where `response` is the latest message, covers both cases:

```python
resumption = None
if details := response.stop_details:
    match details.type:
        case "max_tokens" | "server_timeout" | "pause_turn":
            resumption = details.resumption

keep_going = bool(resumption and resumption.type == "available")
```